A resumption token, part of the Resumable Messages beta on the Claude API, resumes a turn and alters the scope of the web search tool's `max_uses` limit. Normally `max_uses` caps searches across a whole turn. When the turn is resumed with such a token, the cap applies to each request separately. The total number of web search calls in that turn can therefore end up higher than the `max_uses` value.